**What exactly ends up on the remote machine when Claude Desktop connects over SSH, and where does it come from on an offline install?**

Claude Desktop puts two programs on the host for an SSH remote session: the remote server and the Claude Code engine. When Claude Desktop on third-party (3P) was installed with the offline installer, the installed package already contains copies of both programs for Linux hosts. Claude Desktop sends those copies to the host over the SSH connection, so setting up a Linux host needs no download from `downloads.claude.ai`. The bundled copies cover Linux hosts only. The package has neither program for macOS or Windows hosts.